# Two lifetimes: the grant and the access token

Two credentials are involved when an agent in Claude Managed Agents gains access to an MCP server with its own identity, and each runs on a separate clock. The first is the workload authorization grant, a JSON Web Token (JWT) that Anthropic signs and sends to your OAuth token endpoint. The second is the access token that your authorization server returns in exchange. Workload authorization grants are in beta and available by request.

The grant is brief. It expires no later than 45 seconds after issue, and Anthropic sets the claims that describe that window:

```json
{
  "iat": 1796745600,
  "nbf": 1796745585,
  "exp": 1796745645,
  "jti": "K7QZ3M2XVBN4WJ5RT6YHCD2PLE"
}
```

Here `iat` is the issue time, `nbf` the not-before time, `exp` the expiry time and `jti` a unique ID. Subtracting `iat` from `exp` in this excerpt gives 45 seconds. Anthropic also fills in `workspace`, the ID of the workspace where the session runs, and `platform`, which is `managed_agents`. Any claim that your server doesn't recognize should be ignored.

Your server reports the access token's lifetime in its response:

```json
{
  "access_token": "eyJhbGciOiJSUzI1NiIs...",
  "token_type": "Bearer",
  "expires_in": 300,
  "scope": "tickets:read"
}
```

The `expires_in` field belongs in every successful response, since Anthropic relies on it to renew the token ahead of expiry. No refresh token appears, and your server must not issue one. Renewal happens when Anthropic signs a new grant, which carries its own short validity window.